**Is Factory cloud-only? And does it hook into Jira or GitHub?**

It is not cloud-only. Factory, the Claude-powered autonomous software engineering platform, can be deployed locally, in the cloud, in CI/CD (continuous integration and delivery pipelines) and elsewhere. Its Claude Marketplace listing labels this capability "Deploy anywhere."

On integrations, both of the tools you mention are supported. Factory connects to Jira, Notion, Slack and GitHub, and the listing adds "and more," so those four are examples. Connected tools matter to the work itself, because Factory's agents, called Droids, draw context from them along with repositories.